**MCP connector and vaults on a self-hosted server**

The MCP connector links an agent to an MCP server, and a vault stores the token for that server. Using them on a self-hosted Claude Managed Agents server adds a step to what the hosted guides describe: the MCP server's host must be added to the allowlist for MCP servers. If you use OAuth credentials, add a second entry for the host of the token endpoint.